Three kinds of token should be turned away by the endpoint that an admin hosts to serve per-user config to the Claude for Office add-in under `entra_sso=1`: expired ones, ones from another tenant, and ones minted for a different app. Expiry is read from `exp`, which libraries handle. The tenant is read from `iss`, which has to equal `https://login.microsoftonline.com/<YOUR_TENANT_ID>/v2.0`. The app is read from `aud`, which has to match `c2995f31-11e7-4882-b7a7-ef9def0a0266` (the add-in's default app ID) or, when the manifest sets `graph_client_id`, the GUID of the admin's own app. These checks are part of the bootstrap endpoint's Entra JWT validation.